**Our outcomes spreadsheet is a mess, about 500 rows with gaps. Should I boil it down to a tidy summary before giving it to Claude for our impact report?**

Upload the raw data instead of a pre-summarized report. Claude can handle messy spreadsheets, incomplete datasets and varied formats. Working from the actual source data lets it spot trends, calculate metrics and create visualizations you might not have thought of. With 500 rows of participant outcomes, send all 500: Claude can find patterns across the complete dataset that would not show up in a sample. Once the report is drafted, cross-check its critical metrics against your source records before sharing it.